**Three coding labels for every adverse event**

For analysis, each adverse event in a study receives a System Organ Class (SOC), alongside a Lowest Level Term (LLT) and a Preferred Term (PT). All three come from the Medical Dictionary for Regulatory Activities (MedDRA), and the protocol states the dictionary version. Anthropic's clinical trial protocol skill, published in the `anthropics/life-sciences` repository, applies this coding to all adverse events as part of its adverse event reporting guidance.